**Two ways tool calls go wrong when an OpenAI SDK calls Claude**

One failure is loud and one is quiet. In the loud case, some models answer with a 400 error because the request forced a tool call, with `tool_choice` set to `"required"` or to a named function. Switching to `"auto"` resolves that. In the quiet case, the request succeeds but the tool arguments may not match the supplied schema, since the function calling parameter `strict` is disregarded. Enforced schemas need structured outputs on the native Claude API. Both behaviors belong to Anthropic's OpenAI SDK compatibility layer.